**Can I use Claude Cowork on the free plan? And does it work offline?**

Neither works. Claude Cowork is limited to paid Claude plans: Pro, Max, Ultra, Team, and Enterprise. It also needs an active internet connection throughout the session. Those two requirements, a paid subscription and a live connection, apply to every Cowork task. If your task also involves local file access, browser use, or computer use, there's a third requirement: the Claude Desktop app for macOS or Windows, open and connected on the computer Claude needs to reach.